Batch processing and fast mode each have their own rates on Claude Fable 5.2 and Claude Mythos 5.2, in USD per million tokens:

| Mode | Input | Output |
| --- | --- | --- |
| Batch processing | $4 | $20 |
| Fast mode | $16 | $80 |

Both models share these prices. For comparison, their standard rates are $8 for base input and $40 for output.